**Q: Our team lives in Word and Outlook all day. How would we actually use Claude with Microsoft's apps?**

Legal teams have two routes into Microsoft 365, as Anthropic's guide for the legal industry describes them.

The first is add-ins from the Microsoft Marketplace, which put Claude inside Word, Outlook, Excel and PowerPoint. With them, a lawyer can redline a contract with tracked changes and turn the analysis into a memo without leaving the app.

The second is the Microsoft 365 connector, which lets Claude search and analyze content in Outlook, Teams, SharePoint and OneDrive. Outlook appears in both lists: it has an add-in, and its content is also reachable through the connector.